**Rule object (Claude Cookbook content moderation rule language)**

A rule in the JSON rule language of the Claude Cookbook guide "Content policy enforcement with Claude" carries `id`, `policy_ref`, `policy_text`, `action` and a `when` condition, with `scope` as an optional second condition. `action` accepts `block`, which rejects the content, or `flag`, which sends it to human review. If `action` is absent, the engine uses `flag`. This synthetic rule is not compliance guidance:

```json
{
  "id": "5.1_nj_gambling_helpline",
  "policy_ref": "5.1",
  "policy_text": "Gambling creatives running in New Jersey must display the 1-800-GAMBLER helpline.",
  "action": "block",
  "scope": {
    "all": [
      {"field": "state", "op": "eq", "value": "NJ"},
      {"field": "ad_category", "op": "eq", "value": "gambling"}
    ]
  },
  "when": {
    "not": {"field": "disclaimer_text", "op": "regex", "value": "1-800-GAMBLER"}
  }
}
```